A manufacturing engineer hands over four shop-floor files during setup and asks what each will be used for.

The `onboarding` skill of the Claude for Manufacturing plugin classifies every file and routes it to a later numbered step, which mines it for specific things:

- A tabular export goes to Step 3, for source identity, cadence, timezone hints and shift times.
- An asset or equipment register goes to Steps 3 and 7, where assets, work centers and cells feed vocabulary and machine classes.
- A routing or cycle-time export goes to Step 7, for setup hours and cycle times by work center, treated as candidate machining data.
- A shift calendar or HR document goes to Step 4, for the shift pattern.

The calendar gives only a hint about the production-day boundary, so he will still be asked that question directly in Step 4.